**Cache matching on the request that clears a turn-scoped message**

Turn-scoped system messages (`clear_at: "next_user_message"`, a Claude Messages API beta using `mid-conversation-system-clear-at-2026-08-21`) stop rendering as soon as a later user message is appended. On that clearing request, a prompt cache breakpoint keeps matching if it sits on the turn that the cleared message followed or at any earlier point. The closest position gives the smallest amount of rework: when the breakpoint is on that turn itself, the only thing reprocessed is the single assistant turn lying between the cleared message and the new user message.